Every request from a landscape-design planner started failing with a 400 error on the morning its developer switched the main model to `claude-fable-5-2`. The planner has a second model, Claude Fable 5, that the main one consults, and nobody had touched that setting.

The cause is a pairing rule of the advisor tool, a beta feature of Claude Platform. The main model is the executor and the consulted model is the advisor. Only two models can advise a Claude Fable 5.2 executor: Claude Fable 5.2 itself and Claude Mythos 5.2. Advisors that worked under a Claude Fable 5 executor, Claude Fable 5 and Claude Opus 5.5 among them, now produce the 400 error.

The fix is to change both names together and set the advisor's `model` to `claude-fable-5-2` or `claude-mythos-5-2`. Claude Mythos 5.2 is available only to organizations verified through Anthropic's verification programs.